An on-call engineer at a travel booking service sees a 403 in the logs of the job that retires old identity providers from the Claude API organization. The job records only status numbers, so he can't tell one kind of failure from another. The job calls the beta Archive Federation Issuer endpoint, `POST /v1/organizations/federation_issuers/{federation_issuer_id}/archive`, which archives a registered external OIDC identity provider. Besides the general HTTP errors that any Claude API method can return, this endpoint has a specific error code, `sandbox_egress_restricted`, sent with HTTP status 403. The code is the value of `error.details.error_code` in the response body. He changes the job to parse the body and log that field next to the status, which shows whether a given 403 is `sandbox_egress_restricted`.